The washing machine has died, and Ellen has narrowed the replacements to three. One store's page lists the specifications, another shows a different price, and the customer opinions are scattered across several sites.

Shopping is one of the uses Anthropic highlighted for Claude with web search, the feature that lets Claude search the internet. According to Anthropic's March 2025 announcement, shoppers can compare product features, prices and reviews across multiple sources to make more informed purchase decisions. Ellen could name her three machines and ask Claude to compare them on those points. Claude processes relevant sources and delivers them in a conversational format, and it gives direct citations for web information, so she can check a price or a review at its source before she buys.